To set a lower time bound on a Compliance API request, join the field and the operator with a dot, which gives a name such as `created_at.gte`. The same kind of bound on the Safety Cases API is written with brackets instead, so there the name looks like `updated_at[gte]`. To filter on a list of values, add `[]` to the name, as `activity_types[]` does. To move through results, use whichever paging parameter that Claude Platform endpoint defines: `after_id`, `before_id`, or `page`.